**Capacity planning: which limits apply to an agent session?**

*We already track our Messages API token limits. Is Claude Managed Agents covered by those numbers, or does it have its own?*

Plan for both sets. Calls to Claude Managed Agents (beta) endpoints, such as creating a session or listing agents, count against request-per-minute (RPM) limits scoped to your organization. Those RPM limits are separate from the Messages API token limits.

Model inference inside a session is the other half. It still draws from your organization's standard ITPM/OTPM limits, the per-minute limits on input and output tokens. A workload can stay far below the RPM ceilings and still run into the token limits when its sessions do a lot of inference.